Gareth, a freelance mobile developer, sometimes starts Claude Code in `apps/ios` and sometimes in `apps/android` of the same git repository. To keep his personal overrides everywhere, he has been copying a local settings file into each folder.

On his Mac the copies are unnecessary. Claude Code loads `.claude/settings.local.json` from the root of the git repository, even when the session starts in a subdirectory. One file at the root therefore serves both app folders. This differs from `.claude/settings.json`, which loads from the current working directory's `.claude/` folder and has no parent-directory fallback.

The rule has exceptions. In some cases Claude Code doesn't use the repository root for `.claude/settings.local.json`, and Windows is one of them. If Gareth opens the same repository on a Windows machine, he shouldn't count on the root file applying to a session started in a subdirectory.